The team behind a warehouse inventory assistant has added its AWS KMS key in the Claude Console, and the check shows **Connected**. They created a fresh workspace for the assistant and now need that workspace to use the key.

On Claude Platform, a customer-managed encryption key (CMEK) is put to use by attaching it to a workspace. Attaching can't be undone, so pick the workspace carefully. On the Data retention page:

1. Select the workspace from the dropdown menu at the top.
2. Under **Encryption key**, select the key and click **Save**.
3. Select the checkbox confirming that you have read the CMEK documentation, then click **Confirm**.

The message **Workspace settings updated.** marks success. A new workspace suits this well because existing data stays under Anthropic's key, and the workspace must be one that retains data.